Rukmini looks after the Claude account for a forty-person architecture practice, a job she does between project meetings. When she signs in on a Monday, her question is simple: is there anything she should be doing for the firm's account, and is there one place where she can see it?

Claude has a page for this, called Home. It is meant for admins on the Team and Enterprise plans, and it gathers the next steps for their organization in one place. An admin who opens Home sees on a single page what to do next. If Rukmini's practice is on the Team plan or the Enterprise plan and she is one of its admins, Home is the page where she can read what comes next for her organization.